`unset ANTHROPIC_API_KEY` and `export ANTHROPIC_AUTH_TOKEN` are the environment steps of an `ant` CLI sign-in for Claude Platform's Admin API, and they change only the shell in which they ran. Closing that shell undoes both. To carry on in the same shell, clear the token:

```bash
unset ANTHROPIC_AUTH_TOKEN
```

Then set `ANTHROPIC_API_KEY` again if you use it. The CLI's active profile is a separate matter, since other shells share it.